**Removing a service account from a workspace at the command line**

To drop a service account from a workspace with curl, put the two IDs in `$SERVICE_ACCOUNT_ID` and `$WORKSPACE_ID`, and use an `org:admin` OAuth access token as the bearer token. That token comes from `ant auth login --scope org:admin` or a workload identity federation rule, and an Admin API key cannot replace it.

```bash
curl https://api.anthropic.com/v1/organizations/service_accounts/$SERVICE_ACCOUNT_ID/workspaces/$WORKSPACE_ID \
    -X DELETE \
    -H 'anthropic-version: 2026-10-21' \
    -H "Authorization: Bearer $ANTHROPIC_API_KEY"
```

The command reaches the Claude API's beta organization endpoint called Remove Workspace From Service Account.